Claude Cowork, in the description given by Anthropic sales leader Travis Bryant, wraps the same engine as Claude Code in an interface he can work in. Bryant had tried Claude Code but never got comfortable working with the terminal. He says Claude Cowork was the point at which it clicked for him: he finally had a way to hand off work and trust that it would get done.